**Q: Our Claude Enterprise org was in the MCP tunnels research preview, so we already have access to the current release, right?**

Being in the research preview isn't enough, because that access doesn't carry over. You can tell where you stand by opening the research preview tunnel's page in claude.ai under **Organization settings > Tunnels**. When your organization has access to MCP tunnels, that page shows a **Beta** badge or a **Beta token**. Either one confirms access.

If the page shows neither, ask your Anthropic account team for access to MCP tunnels, and then look at the page again. Do this check before you follow any migration steps for the tunnel.